**Troubleshooting: problems adding the scvi-tools skill to Claude**

The scvi-tools skill, also called the scVI-Tools skill bundle, brings deep learning-based single-cell analysis to Claude and is downloaded as a ZIP file. The checks below are grouped by where the skill is being added.

**Claude.ai shows no skills or no Add option.** An individual user normally downloads the ZIP file, opens skills in Claude, selects Add, chooses the upload option and picks the skill ZIP file. When skills or Add cannot be found, search Settings for "Code execution" and make sure that it is on. A user on a Team or Enterprise plan should contact the team admin instead.

**An Organization Owner needs to check the organization's setup.** On a Team or Enterprise plan, two switches have to be on before the owner uploads the skill. Open Organization settings, search for "Skills" and click the first result. Confirm that the switch for skills and the switch for code execution are both turned on.

**It is unclear whether Claude Code has the skill.** Start Claude Code and run `/skills`. A completed installation shows `scvi-tools` in the list.

**The Claude Code list does not include scvi-tools.** Compare the installation with the expected layout. The ZIP file is unzipped on the user's own computer into a new folder named `scvi-tools` inside `~/.claude/skills/`, and the skill's `SKILL.md` file has to end up here:

```
~/.claude/skills/scvi-tools/SKILL.md
```

Check both the folder name and the location of `SKILL.md` against that path.